Which machine, and with what installed? A developer at a moving company has terminals open to a laptop, a Kubernetes cluster, and three Linux servers, and she wants to know where a certificate repair for Claude's crew-scheduling tools begins.

Her tools reach Claude through Claude Enterprise MCP tunnel installs. When an install that worked before loses its stored certificate authority (CA) and setup adds a new one, the install has to be switched to that CA. The switch needs OpenSSL 3, and it opens with an `openssl verify` check. The place depends on the deployment tool. For Helm, the switch is made in the cluster. For Docker Compose, it's made on the first host, and any added hosts get a copy of the new certificate afterward. On a research preview tunnel, these steps require release 3.0.0 or later.